Remove Federation Rule Workspace is a Claude API beta organization endpoint that removes a workspace from a federation rule. Both the rule and the workspace are named in its path:

```
DELETE /v1/organizations/federation_rules/{federation_rule_id}/workspaces/{workspace_id}
```

Calls require an OAuth access token with the `org:admin` scope, and the endpoint does not accept Admin API keys.